**Limits on workspace setup in Claude Code plugin evals**

Setup for a plugin eval run has 120 seconds and must exit with status zero. It should produce only files and git state, because project configuration written during setup does not get loaded. These limits apply to the scaffold script declared in a case's `context.scaffold_script`. When that script overruns the time limit or returns a non-zero exit code, `claude plugin eval` gives the run a score of 0 and shows the error `scaffold failed`. The command is available in Claude Code v2.1.269 or later.